Suppose you want an agent to divide a large task among many agents by writing a program, and you need to know which Claude Platform API offers that. The capability is called dynamic workflows. It is offered in beta, for all models, and needs the beta header `managed-agents-2026-04-01`. The API to build on is Managed Agents, the API of Claude Managed Agents.